**Which values come back rather than go in**

While drafting internal notes for new hires at a game studio, a technical writer named Mei-Lin needs to separate the settings that engineers type from the values they can only look up once an automated account belongs to an Anthropic workspace.

For the `anthropic_workspace_service_account` resource in the Anthropic Terraform provider (public beta), engineers type three arguments: `service_account_id`, `workspace_id` and `workspace_role`. The look-up list also has three entries, all read-only:

- `created_by_actor_id` is a String holding the tagged ID of the actor who created the membership.
- `id` is a String, described as the tagged service account ID.
- `implicit` is a Boolean that is true for the implicit default-workspace membership every service account has when no explicit membership exists.

Mei-Lin's notes can tell readers to leave these three attributes unset in their configuration, since read-only values are reported and not assigned.